**Carrying an agent's reasoning between tool calls and turns**

An agent that calls tools may need to reason after one call and before the next, and it may need that reasoning to still be there on the following turn. On Claude Platform, an agent built on Claude with thinking (Claude's reasoning feature) can do both. Developers looking for a worked demonstration can find one in Anthropic's thinking examples, where a small inventory agent serves as the sample. Its title is "Build an agent that thinks across tool calls."